A genuine, unmodified build can earn its own credential for the Claude API instead of carrying a key inside the app. An iOS or macOS installation proves its integrity with a service from Apple, then receives a short-lived access token from Anthropic that charges the developer's workspace. Requests travel directly from the device, so the team operates no proxy. This authentication method is called App Attest, and it is used through the beta Claude for Foundation Models Swift package, which needs the OS 27 betas.